The onboarding quiz for new engineers at a board-game marketplace includes a true-or-false item: "Because our Claude agent's commands run on our own servers, that part of the service has a different HIPAA status from the rest." The author of the quiz needs the correct answer for the key.

The answer is false. Running the commands in-house means using self-hosted sandboxes, a beta feature of Claude Managed Agents in which a worker process on your infrastructure executes the agent's tool calls. Managed Agents is not eligible for HIPAA, and that status extends to all of its sub-features, self-hosted sandboxes included. It covers these endpoints:

- `/v1/agents`
- `/v1/sessions`
- `/v1/environments`

So the key can say that neither Anthropic's cloud sandboxes nor self-hosted ones can be used under HIPAA, whether the call defines an agent, starts a session or sets up an environment.